The `/pdf-viewer:annotate` command in Anthropic's PDF Viewer plugin supports stamps and images as annotation types. A stamp can carry any label, and the command gives APPROVED, DRAFT, CONFIDENTIAL and REVIEWED as examples. Image annotations can be signatures, initials or logos. For images, the command refers to `/pdf-viewer:sign`, the plugin's command for placing a signature or initials image on the page.